The history of a student robotics team's repository is full of entries like "stuff" and "fixed it". The mentor wants Claude to turn a one-line description of each change into a tidy, uniform message.

An Agent Skill on Claude Platform, which is a `SKILL.md` file of instructions that Claude loads when relevant, can teach the format through the examples pattern. It lists several input/output pairs and finishes with a style rule:

````markdown
**Example 1:**
Input: Added user authentication with JWT tokens
Output:
```
feat(auth): implement JWT-based authentication

Add login endpoint and token validation middleware
```

**Example 2:**
Input: Fixed bug where dates displayed incorrectly in reports
Output:
```
fix(reports): correct date formatting in timezone conversion

Use UTC timestamps consistently across report generation
```

Follow this style: type(scope): brief description, then detailed explanation.
````

Each pair shows a summary line plus a body, and the last sentence states the shared rule. A third pair can cover a `chore:` commit with a bulleted body.